Anthropic's "Claude for Security Leaders, Level 2" workshop includes an exercise called "Make the threat model drive the scan." Attendees begin with a threat model for the workshop's practice app. They correct what that threat model gets wrong about trust, and a demo then shows them what a rescan of the app changes.